**Letting a long task run without constant interruptions**

Aisha, a backend engineer, hands Claude Code a lengthy refactor and turns to other work. Whenever she looks back, Claude is waiting for her to approve something. She would like it to keep moving, though not entirely unchecked.

Claude Code's Auto mode is the permission mode for this; permission modes set how much oversight the user keeps, and Shift + Tab cycles among them. In Auto mode, Claude works without routine permission prompts, and a safety check in the background screens most actions. The check covers most actions, not all of them. If something gets blocked, Claude usually looks for a safer approach or asks Aisha for the go-ahead, so she may still need to respond from time to time.